**I'm fairly new to paid ads. Our leads fell off and each one now costs more, and I have no idea why. Is there anything in PaidSync.ai's plugin for Claude that looks into this?**

There is. The Google Ads and Meta Ads Skills plugin by PaidSync.ai includes ads-drop-diagnosis, a skill that its Claude marketplace listing says explains why ad results dropped or why cost per result rose. You can give it either a day-by-day export or an export covering two periods, and the data may come from Google Ads, Microsoft, Meta or LinkedIn. PaidSync.ai suggests it for prompts such as "why did results drop" or "CPA went up", both of which match the situation you describe.